**Can a Haiku or version 4 Claude model reason while calling tools?**

Both Haiku IDs, `claude-haiku-5-5` and `claude-haiku-4-5-20251001`, can. Among the other version 4 models, the supported IDs are `claude-opus-4-8`, `claude-opus-4-7`, `claude-opus-4-6`, `claude-opus-4-5-20251101`, and `claude-sonnet-4-6`. The remaining choices are `claude-opus-5-6`, `claude-opus-5-5`, `claude-opus-5`, `claude-sonnet-5-6`, `claude-sonnet-5-5`, `claude-sonnet-5`, `claude-fable-5-2`, `claude-fable-5-1`, `claude-fable-5`, `claude-mythos-5-2`, `claude-mythos-5-1`, `claude-mythos-5`, and `claude-mythos-preview`. Together these make up the supported models for the Claude Platform feature named thinking with tool use.